The operations lead at a ski-resort booking company has heard that Claude agents can run on a server her own team operates. She has spare cluster capacity and would like to try it for lift-pass support, but she doesn't know how to get in.

The product she means is self-hosted Claude Managed Agents, a server with the same API as Anthropic's hosted Managed Agents service. Access comes by request, so her first step is to contact her Anthropic account team.

It's worth checking with colleagues beforehand. If she belongs to a Claude Console organization that already has access, she signs in to the Claude Console at https://platform.claude.com and switches to that organization.